**Where do I find the official docs for the Zoom Video SDK on macOS? I'm using the Zoom plugin for Claude.**

The partner-built Zoom plugin, kept in the GitHub repository anthropics/knowledge-work-plugins, has a macOS reference map inside its `video-sdk` skill. That map points to two documentation anchors for the Zoom Video SDK on macOS:

- Integration docs: https://developers.zoom.us/docs/video-sdk/macos/
- API class index: https://marketplacefront.zoom.us/sdk/custom/macos/annotated.html

The two links sit on different hosts. The integration docs are on `developers.zoom.us`, while the API class index is on `marketplacefront.zoom.us`. Within the repository, the map itself is the file `partner-built/zoom-plugin/skills/video-sdk/macos/references/macos-reference-map.md`.